A conference organizer's engineer, Lucía, wants failed Zoom calls repeated when the failure is temporary and abandoned at once when repeating cannot help. She also wants to know exactly how many calls will go out.

The generic `retry<T>(fn, opts, isRetriable)` function in the Zoom plugin's distributed meeting fallback reference (`anthropics/knowledge-work-plugins`) covers both needs. Its `RetryOptions` are `retries`, `baseMs` and `maxMs`.

```ts
export async function retry<T>(fn: () => Promise<T>, opts: RetryOptions, isRetriable: (e: any) => boolean): Promise<T> {
  let lastErr: any;
  for (let i = 0; i <= opts.retries; i += 1) {
    try {
      return await fn();
    } catch (e) {
      lastErr = e;
      if (i === opts.retries || !isRetriable(e)) break;
      await sleep(backoff(i, opts.baseMs, opts.maxMs));
    }
  }
  throw lastErr;
}
```

The loop calls `fn` up to `retries + 1` times, so `retries: 4` allows five calls. Between attempts it sleeps for `backoff(i, baseMs, maxMs)`, an exponential delay with random jitter. It stops early when `isRetriable(e)` is false, and it throws the last error on giving up. The reference's meeting creation example treats statuses 429, 500, 502, 503 and 504 as retriable.